Whether a caught Claude API error was preceded by other attempts depends on where it occurred. For a request that failed outright, any automatic retries by the SDK came first and did not succeed. For an error sent partway through a stream that had started, the SDK didn't try the request again at all; such an in-stream error is called an error event.